`betaZodTool` gained `eager_input_streaming: true` as an option in version 0.136.0 of `@anthropic-ai/sdk`, the Claude API TypeScript SDK. This beta helper defines a tool from a Zod schema, and the flag keeps the API from buffering the tool's input parameters. On 0.136.0 and later the flag is passed with the other options. Earlier releases need it added by spreading the returned tool: `{ ...betaZodTool({...}), eager_input_streaming: true }`.

```typescript
// @anthropic-ai/sdk 0.136.0 and later
const getWeather = betaZodTool({
  name: "get_weather",
  description: "Get current weather for a location",
  inputSchema: z.object({ location: z.string() }),
  run: async ({ location }) => `72°F and sunny in ${location}`,
  eager_input_streaming: true,
});
```